A business intelligence developer is comparing ways to let Claude answer questions that span several company systems. Her worry is that a connector might fetch rows without grasping what the fields mean or how a record in one system relates to a record in another.

The Claude marketplace listing for CData Connect AI speaks to that concern. It claims that Connect AI is "the only managed MCP platform built with semantic intelligence that understands your data's metadata and relationships across systems for multi-source analysis." MCP here refers to the server connection between Claude and the data sources. In plain terms, the claim is that the platform understands both the descriptive information about a customer's data and the links between systems, so analysis can draw on several sources together. The word "only" is the listing's own assertion, and she would note it as such in her comparison.